A freelance web designer heard from a friend that small businesses can knock up to a fifth off their business income before tax, and she wants to know whether her quarterly estimate already includes that.

She is thinking of the QBI deduction, worth up to 20% of qualified business income. The tax-season-organizer skill in Anthropic's Small Business plugin places it in the definition of adjusted net income, the figure used for the income tax calculation:

```
Adjusted net = net profit − (SE tax ÷ 2) − QBI deduction (if applicable)
```

SE tax here is self-employment tax, half of which is deductible. The skill describes the QBI deduction as significant for many small businesses, but it leaves the deduction out of the base estimate. Claude is told to note that omission and that the accountant should apply it. The designer's estimate, then, does not yet include it.